`roles/claude.user` is the Google Cloud IAM role that lets an identity call Claude Models on Google Cloud (Anthropic managed), the Claude API that Anthropic operates behind a Google Cloud project. The role is granted on the project, and it must go to the identity that makes the calls. It is one of the platform's three IAM roles, alongside `roles/claude.admin` and `roles/claude.viewer`.